An engineer inherits a half-finished setup from a colleague who left a video-captioning company. Several workspaces have similar names, and no notes say whether the one meant for customers was configured with the safeguards turned on.

The Claude Console shows the answer. Turning on Enterprise Frontier Safeguards (EFS) turns off Anthropic Human Review, and the way to verify an EFS workspace is to read a field in its side panel. The engineer opens the Workspaces page at https://platform.claude.com/settings/workspaces, opens the side panel for the customer workspace, and finds **Case review by**.

Either of two values passes the check:

- **My organization**
- **My organization (approved user profiles only)**

This field is only one part of verification. Before real traffic goes to the workspace, the engineer also confirms that the bucket change took effect, and test requests wait until Anthropic approves the company's first user profile.